A QA team runs an agent that operates a desktop accounting program, clicking through invoice screens to catch regressions. It was built on Claude Opus 4.8. When the team pointed it at Claude Opus 5.6 with the same tool declaration, requests began returning 400 errors.

This capability is computer use, and Claude Opus 5.6 (`claude-opus-5-6`) requires Messages API requests to declare the `computer_toolset_20260801` toolset. Declaring an earlier tool version breaks the rule and can return a 400 error, whichever model the code started from.

Replacing the declaration isn't the whole job for this team. For code coming from Claude Opus 5, Claude Opus 4.8, 4.7, 4.6, 4.5, 4.1, or Claude Sonnet 5, the toolset also changes the agent loop, so the team needs to update its loop code along with declaring `computer_toolset_20260801`.